Ascendion, EPAM, Fractal, Globant, Persistent and Wipro each had Claude certification plans listed in Anthropic's July 23, 2026 announcement. Ascendion planned to certify its entire 8,000-person engineering team before 2027. EPAM was to have more than 10,000 Claude-certified architects, including 250 specialized forward-deployed engineers. Fractal targeted 2,000 certified practitioners, and Globant was growing a practice toward 5,000 certified architects. Persistent expected more than 3,000 certifications by the end of 2026, and Wipro was to certify 10,000 front-line delivery experts within 18 months.